The Claude application connection in PingOne is created as the first step of PingOne single sign-on setup for Claude Team plans, Enterprise plans, and Console organizations. In the PingOne admin console, the admin goes to Connections → Applications → + Add Application and selects "SAML Application." The admin then names the application "Claude" and clicks "Configure."